**Q: I've administered our OpenText workspace for a while, and my understanding is that an AI assistant connected through OpenText SDP stays within the permissions each user already has. Have I got that right, and how does it sign in?**

Yes, that matches what the Claude marketplace listing for OpenText SDP says. The plugin is the official Model Context Protocol (MCP) server for OpenText delivery products, and it supports two ways of authenticating: OAuth 2.1 or API access keys. According to the listing, this authentication means that "every action respects the user's existing workspace permissions." The wording covers every action, so it applies when an assistant searches or reads work items and delivery data as well as when it creates or updates them.